# Code review: rebuilding history in a Claude Sonnet 5.5 tool loop

The submitted Python code runs against the Claude API with adaptive thinking. `response` is Claude's first reply to `question`, `tool_block` is its `tool_use` block (Claude's request to run a tool), and `tool_result` is the tool's output.

```python
kept = [b for b in response.content if b.type in ("thinking", "tool_use")]
messages = [
    {"role": "user", "content": question},
    {"role": "assistant", "content": kept},
    {"role": "user", "content": json.dumps(tool_result)},
]
```

**Comment 1: the filter loses blocks.** It discards `redacted_thinking` blocks, which have to stay in the history along with ordinary `thinking` blocks and their signatures. It also removes `text` blocks. The assistant turn should be `response.content` itself: all blocks, same order, nothing changed.

**Comment 2: the tool output has the wrong shape.** A result goes back as a `tool_result` block inside a user turn, with `tool_use_id` set to `tool_block.id`.

**Comment 3: later refactors must not touch signatures.** Thinking blocks are returned byte-for-byte. A Claude Cookbook test on Claude Sonnet 5.5 changed four trailing characters of a `signature` and received a 400 `invalid_request_error` reading "messages.1.content.0: Invalid `signature` in `thinking` block".

**Comment 4: the rest of the request should match the first call.** The follow-up should send the same system prompt, the same tools and the same thinking configuration as the request that produced `response`.

Suggested replacement:

```python
messages = [
    {"role": "user", "content": question},
    {"role": "assistant", "content": response.content},
    {
        "role": "user",
        "content": [
            {
                "type": "tool_result",
                "tool_use_id": tool_block.id,
                "content": json.dumps(tool_result),
            }
        ],
    },
]
```

This layout of unchanged question, complete assistant turn and tool result is the one that ended with `stop_reason=end_turn` in the Cookbook's Claude Sonnet 5.5 example.